**Giving Claude exact values instead of prose to parse**

Numbers written into a sentence or drawn in a chart have to be parsed out before they can be used. A Claude Agent SDK custom tool can avoid that by returning the raw values as fields of a JSON object placed beside the `content` array, not inside it. That optional object is called `structuredContent`. It is available directly to handlers defined with `tool()` in TypeScript. Handlers defined with Python's `@tool` decorator can't deliver it, because the decorator leaves it out when forwarding the return dict.